**How do I recognize an RBAC Group's ID?**

My notes are full of Claude identifiers and I've lost track of which ones are groups. What does a group's ID look like, and does the response say what kind of object it is?

**Answer:** Going by the example response of the Claude API's Get RBAC Group endpoint, a group's `id` begins with the prefix `rbac_group_`, as in `rbac_group_012rppKaSVsmTo6NqRDXQXNF`. The same response labels the object with a `type` field set to `"rbac_group"`. Role IDs in that example start with `rbac_role_` instead, which helps tell the two apart. Get RBAC Group is a beta organization endpoint, and the RBAC Groups API is restricted to Claude Enterprise organizations.